Before asking Claude for storefront materials, a bookshop owner wants to know what he would actually be handing to his local print shop. A pretty preview on screen is not enough for him.

Claude Academy's "Create brand assets" example shows what Claude delivered for a coffee shop, Morning Ritual, which had uploaded its branding guidelines and stated its print specs. There were three files:

- `morning_ritual_business_card.pdf`: a print-ready 3.5" × 2" business card with 1/8" bleeds and crop marks.
- `morning_ritual_qr.png`: a high-resolution QR code linking to the shop's website.
- `morning_ritual_poster.pdf`: a print-ready 18" × 24" flyer in CMYK color at 300 DPI.

To aim for a similar set, the bookshop owner uploads his own guidelines and gives Claude the dimensions, contact details and print specs for each piece.